A language tutor wants to see every lesson he recorded between March 1 and March 6, 2026, so he can pick one to review before the next class. He has no keyword in mind, only the dates.

The Zoom MCP server's `recordings_list` tool lists recordings by user and date. The example in the Zoom plugin's zoom-mcp skill sets `userId` to "me", gives the range with `from` and `to`, and sets a `page_size`:

```text
recordings_list
  userId: "me"
  from: "2026-03-01"
  to: "2026-03-06"
  page_size: 50
```

The tool needs the scope `cloud_recording:read:list_user_recordings`. Listing is step one of the skill's recording-oriented retrieval path. After choosing a lesson, the tutor moves to step two and calls `get_recording_resource` with that meeting's UUID or recording ID.